**Q: I'm new to writing up UI components. What does the write-up from `/design-system document` in Anthropic's Design plugin include?**

The design-system skill's document template begins with a description of what the component is and when to use it. Variants are listed next, each with a note on when to use it. Props, meaning the component's properties, get a table in this shape:

```markdown
| Property | Type | Default | Description |
|---|---|---|---|
| [prop] | [type] | [default] | [description] |
```

A states table covers default, hover, active, disabled and loading, giving the visual and the behavior for each. The template finishes with accessibility details, a table of do's and don'ts, and a code example appropriate to the framework.